`/web-setup` in the Claude Code CLI does more than send your `gh` token. If you have no cloud environment yet (the saved configuration for a session's network access and startup), it then tries to create one named **Default**, with **Limited** network access and no setup script. Open the environment selector to check whether it exists, edit it, or add environment variables. After `/web-setup` completes, you can start cloud sessions from the terminal with `--cloud` or set up recurring tasks with `/schedule`.